Claude Opus 4.7 was tested by Anthropic at each thinking effort level on end-to-end UI automation tasks spanning desktop applications, browsers, and multi-application workflows. At high effort it came close to the highest task success rate with roughly half the output tokens of max. Max used more tokens and produced the best score. At low, medium and high effort, Opus 4.7 used approximately the same tokens as Claude Opus 4.6 while improving the OSWorld score. Anthropic published these results on May 13, 2026 in its computer use best practices article.